**`downloads.claude.ai` in Claude for Government**

`downloads.claude.ai` supplies components that Claude Desktop needs, and blocking `*.claude.ai` blocks it too. On devices set up with the standard installer, Chat conversations, Cowork tasks, and Code sessions then cannot start unless the app has already downloaded those components. App updates often change one or both components, after which the sandbox virtual machine that runs Cowork shell commands and Advanced file analysis in Chat cannot start until the new versions arrive from that host. The offline installer variant includes the components, so devices installed with it are unaffected.